**Verification in Claude Code**

Verification, as the Claude Code team at Anthropic uses the word, means giving Claude a way to check its own output. The team ranks it as the single most impactful of its workflow tips for Claude Code, a collection that also covers parallel execution, planning, automation and customization. Its advice is direct: a user who takes up only one of these practices should take up verification.